Consider an iPhone chat app that uses App Attest to send a conversation to Claude Opus 5.6 through the Claude API. Anthropic keeps the request, with whatever earlier messages it includes, and keeps the model's response too. The same is true for Claude Fable 5.2. Both belong to the group called Covered Models, which require data retention of 30 days. A developer whose iOS or macOS app calls any Covered Model should state this in the privacy policy and also in the App Store privacy details.